A university IT analyst, Ingrid, is writing a custom sync to a Zoom Virtual Agent knowledge base through the API. Her OAuth credentials are in place, but the job still has to be told which knowledge base to work with, and she does not know where that identifier is shown.

The virtual-agent skill in the partner-built Zoom plugin, from Anthropic's knowledge-work-plugins GitHub repository, names the environment variable `ZVA_KB_ID` for this purpose. It holds the knowledge base ID for custom API sync and sits in the Knowledge Base API Automation group, together with the Server-to-Server OAuth variables such as `ZOOM_CLIENT_ID`.

The KB ID itself is found in the Knowledge Base settings in Zoom's AI Management. Ingrid opens those settings, copies the ID and stores it as `ZVA_KB_ID`.